Lucía's restaurant takes tables of one to twelve, so she put `minimum` and `maximum` on the party size in her reservation tool's schema. The moment she asked the Claude Messages API to enforce that schema, the request came back with a 400 error.

As of October 2026, strict tool use (`strict: true`, which makes Claude's tool input match the schema) doesn't support bounds. A request whose schema uses `minimum`, `maximum`, `minLength` or `maxLength` returns a 400 error. The fix has two parts. Lucía removes the keywords and states the range in the field's description, where Claude can read it:

```json
"party_size": {
  "type": "integer",
  "description": "Number of guests, from 1 to 12."
}
```

She then checks the range in her own code, in a validator function. In Python, Pydantic's `@field_validator` is one such function. Strict tool use still holds `party_size` to an integer.